# Worked example: interpreting a List Session Thread Events response on Amazon Bedrock

A developer lists the events of a thread in a Claude Managed Agents session on Amazon Bedrock (a beta API) and receives this 200 response:

```json
{
  "data": [
    {
      "id": "sevt_011CZkZGPp1iBcp4kaQSihUm",
      "content": [
        {
          "text": "Summarize claim 2291.",
          "type": "text"
        }
      ],
      "sent_by": {
        "arn": "arn:aws:iam::111122223333:role/ExampleRole",
        "role_id": "AROAEXAMPLEID",
        "type": "role_actor"
      },
      "type": "user.message",
      "processed_at": "2026-03-15T10:00:00Z"
    }
  ],
  "next_page": "page_N"
}
```

**What happened?** The array `data` holds `BetaManagedAgentsBedrockSessionEvent` objects, and this one has a single entry whose `type` is `user.message`. Its `id` starts with `sevt_`. The message itself sits in `content`, an array of blocks, and the only block here is a `text` block reading "Summarize claim 2291."

**When did it happen?** The `processed_at` timestamp is `2026-03-15T10:00:00Z`. The endpoint uses this same field to order the events in `data`.

**Who sent it?** The `sent_by` object names an AWS IAM role. Its `type` is `role_actor`, the `arn` value ends in `role/ExampleRole`, and `role_id` is `AROAEXAMPLEID`.

**Is this the whole thread?** It is not, because `next_page` is present. That field is an opaque cursor string of the form `^page_[A-Za-z0-9_-]+$`, meaning the prefix `page_` followed by letters, digits, underscores or hyphens. A response with nothing further to fetch leaves `next_page` out entirely, so the developer needs at least one more request.